Hunting bugs throughout a whole service, migrating code across hundreds of files, and stress-testing a plan from every angle before commitment are Anthropic's examples of problems too large for a single agent to solve in one pass. The company says this is especially so in complex, legacy codebases. For problems of this size, Anthropic points users to dynamic workflows, the Claude Code feature it introduced on May 28, 2026.